Removing `navigate` from what Claude may call, while leaving the other operations as they are, is done when the driver is created. For the beta browser toolset in Anthropic's SDKs, one entry keyed by that member's name is enough, since unchanged members need no listing. Python takes the setting as a keyword argument and TypeScript as a field of the options object; in both languages its name is `configs`.

```typescript
// MyBrowser is your driver class
const browser = new MyBrowser(backend, {
  configs: { navigate: { enabled: false } }
});
```

```python
browser = MyBrowser(
    backend, configs={"navigate": {"enabled": False}}
)
```